Late in the evening, a data engineer named Yusuf tried to create a cloud session from the Claude Code CLI and was stopped by this message:

```text
The cloud environments service returned a response in an unexpected format (HTTP 200 with a non-JSON body). This is usually temporary — try again in a moment.
```

The error means Claude Code could not read the server's answer when it asked for his cloud environments list, and it is usually short-lived. The same holds for the variants about an empty response or a response with no usable environments list. Yusuf should repeat the action, because Claude Code makes a new request for the list on every attempt. Should the message return again and again, status.claude.com shows whether an incident is active.